Directory and project endpoints in the Claude Platform Compliance API (organizations, users, roles, role permissions, groups, group members, projects and project attachments) paginate with an opaque `page` token rather than `after_id` and `before_id`. A client copies `next_page` from one response into `page` on the next request, unchanged, and stops once `has_more` is `false`. A malformed token returns a 400 `invalid_request_error`, and the wording of its message depends on the endpoint.